**Decision guide: what a client sends for a Managed Agents custom tool call**

This guide applies to custom tools, the ones declared under `tools.custom` in the `anthropic_beta_agent` resource of the Anthropic Terraform provider. Each has a `permission_policy` that controls approval, and the policy defaults to `always_allow`. The server applies it call by call and records allow, ask or deny in `evaluated_permission` on the `agent.custom_tool_use` event. A client can work through three questions.

**Did the server deny the call?** Then the tool must not be run. Closing the call is the server's job in this case, and it does so with an error result. Sending a result for that id changes nothing, and the agent carries on with its work.

**Did the server ask?** Then the first message to send is `user.tool_confirmation`, which names the id of the event. The next step depends on the client's own answer. When the client allowed the call, it executes the tool and reports the output in `user.custom_tool_result`, using the same id as the confirmation.

**Did the server allow the call?** Then the client executes the tool and sends `user.custom_tool_result`.

As an illustration, consider a custom tool named `send_invoice`. Under allow, the client runs `send_invoice` and returns the result. Under ask, it confirms first and runs the tool only if it approved. Under deny, no invoice is sent, and the error result comes from the server.